**From a version ID to its full text**

Listing version history in a Claude Managed Agents memory store (beta) yields fields such as `id` and `operation`, which help locate a change. Seeing the complete text at that point takes a second request for that single version, whose response repeats the list fields and adds the full `content` body (`Content` in C# and Go). In Python, with `mem` as the memory and `store` as its store:

```python
versions = client.beta.memory_stores.memory_versions.list(
    store.id,
    memory_id=mem.id,
)
version = client.beta.memory_stores.memory_versions.retrieve(
    versions.data[1].id,
    memory_store_id=store.id,
)
print(version.content)
```

The second request is `memory_versions.retrieve`.